A volunteer coordinator for a food bank tracks shifts in rows and columns. He wants to know whether Claude could start a new tracker, show which ones already exist, and update a tracker's own details.

According to its listing on the Claude marketplace, Zoom Canvas lets Claude manage data tables once it is connected. Three tools in the listing are named for the table as a whole:

- `canvas_data_table_create_data_table`
- `canvas_data_table_list_data_tables`
- `canvas_data_table_update_metadata`

Read by name, these correspond to the coordinator's three questions: creating a data table, listing data tables and updating metadata. They share the `canvas_data_table_` prefix with the listing's separate column and row tools. The Zoom Canvas listing says users just describe what they need, so the coordinator would phrase his request in ordinary language.